A small publisher wants an agent to search manuscript folders and count words, with a simple check before any shell command runs.

Anthropic's sample Python validator for Claude's bash tool (`bash_20250124`) fits as a first filter on requested commands. It splits the command with `shlex.split` and refuses input that is empty or cannot be parsed. The first token must be an approved program. Later tokens fail if they are shell operators or begin with `$` or a backtick.

```python
import shlex

ALLOWED_COMMANDS = {"ls", "cat", "echo", "pwd", "grep", "find", "wc", "head", "tail"}
SHELL_OPERATORS = {"&&", "||", "|", ";", "&", ">", "<", ">>"}

def validate_command(command):
    try:
        tokens = shlex.split(command)
    except ValueError:
        return False, "Could not parse command"
    if not tokens:
        return False, "Empty command"
    executable = tokens[0]
    if executable not in ALLOWED_COMMANDS:
        return False, f"Command '{executable}' is not in the allowlist"
    for token in tokens[1:]:
        if token in SHELL_OPERATORS or token.startswith(("$", "`")):
            return False, f"Shell operator '{token}' is not allowed"
    return True, None
```

Operators attached to a word slip past it, so isolate the session in a container or virtual machine.